Meetings pull Ruben, an engineering manager, away from his terminal many times a day. When he comes back to Claude Code he usually scrolls up to work out where things stood. Lately a short line has sometimes been waiting for him with exactly that information, and he wonders why it isn't there every time.

That line is Claude Code's session recap, a one-line summary of the session so far, shown when you return to the terminal after stepping away. It generates in the background, so it's ready when he switches back. Generation starts once at least three minutes have passed since the last completed turn and the terminal is unfocused.

Two more rules explain the gaps. Recaps appear only once the session has at least three turns, and they never appear twice in a row. For a summary at any other moment, Ruben can run `/recap`.